Omar administers an issue tracker, a data warehouse and a document store. He wants to see which changes Claude made and to be able to remove its access without disabling a colleague's login.

Claude Tag, which is Claude working in Slack channels on Team and Enterprise plans, is built for this. In every tool other than GitHub, Claude works through its own account. Its activity is visible in that tool's logs, and its access can be cut off with nobody else affected.

The pattern has four parts:

1. Give Claude an email address.
2. Add Claude to the tool as a member.
3. Sign in as Claude and create an API key.
4. Add the key as a connector on the Claude Tag admin page.

Omar finishes the issue tracker completely before starting the warehouse.